`tool_changes` is an optional array on the `compaction` block, the context-summary block of the Claude beta Messages API. It records the tool changes of the compacted range as the server returned them: the `tool_addition` and `tool_removal` entries that take the request's `tools` to the tool set in effect at the end of that range. The array should be sent back unchanged together with the block.

```json
{
  "type": "compaction",
  "content": "SUMMARY_AS_RETURNED",
  "tool_changes": [
    {
      "type": "tool_addition",
      "tool": {"type": "tool_reference", "name": "get_weather"}
    }
  ]
}
```